Agent Skills are modular capabilities that extend what Claude can do. A single Skill is a package with three kinds of parts: instructions, metadata, and optional resources such as scripts or templates. The resources are not required, so a Skill may ship without any scripts or templates at all. Claude draws on the contents of a Skill automatically whenever that Skill is relevant to the work it has been given.